**Creating an action URL for a user profile from Rust**

Creation is the only operation that the Anthropic Rust SDK offers for a user profile's action URLs; the client has no method to retrieve, list or delete them. The request is a `POST` to `/v1/user_profiles/{user_profile_id}/action_urls`, and its awaited result is `BetaUserProfileActionUrl`. Code sends it by passing `ActionUrlCreateParams` to `create` on the beta client `client.beta().user_profiles().action_urls()`.

```rust
// request is an ActionUrlCreateParams
client
    .beta()
    .user_profiles()
    .action_urls()
    .create(request)
    .await
```